A head of customer care at a clothing retailer gets two instructions in the same week. Finance wants more of the work automated to protect profit, and the brand team wants shoppers to keep getting the service they expect. He suspects that the conflict is bigger than his department.

Anthropic describes this position in its article "How leading retailers are turning AI pilots into enterprise-wide transformation", calling it "a familiar squeeze" for retailers. According to Anthropic, the squeeze has three parts. Margins are thin. Customer expectations keep rising. And the pressure to automate "runs headlong into the need to preserve service quality."

His two instructions correspond to that third part, and the first two parts are the conditions around it. The article presents the squeeze as background to Anthropic's Enterprise AI Transformation Guide for Retail.